**Design note: splitting an EFS runbook into one-time work and lookup material**

This note proposes a runbook layout for a company that serves Claude to its own customers through Claude Platform and offers them Enterprise Frontier Safeguards (EFS). EFS is in beta and is available under the company's agreement with Anthropic.

*Part A: work done once.* Anthropic's EFS guide for platforms titled "Set up your organization" deals with three items: the terms, the bucket, and the workspaces. The company goes through that organization setup a single time, so Part A should be a project checklist with an owner and a completion date for each of the three items.

*Part B: material consulted when something fails.* The EFS troubleshooting guide for platforms is where an admin looks up an error code. It also addresses changes that get refused and controls that are missing. Part B should point to that guide under three headings that match those symptoms, so an admin can start from what appeared on the screen.

*Part C: the staff side.* The company's engineers and analysts use Claude in an internal organization, which is separate from the organization that carries customer traffic. It can get EFS under the same EFS terms. Part C needs three cautions near the top:

- The link between the two organizations can't be undone, whether the internal organization is newly created or an existing one is linked.
- Linking requires an admin of the customer-traffic organization and of every organization linked to it.
- After linking, only someone who is an admin of all the linked organizations can make changes in the Verification Portal.

A company that doesn't serve Claude to customers shouldn't use this layout. Its path is "Set up Enterprise Frontier Safeguards on Claude Platform."